**Q: My Claude Agent SDK agent runs headless, with nobody around to approve anything. How do I make it refuse calls that would prompt?**

Set the permission mode to `dontAsk`. Claude Code then denies calls that would show a permission prompt, and it does so without calling your `canUseTool` callback, the function that normally handles calls needing approval. This is the mode for a headless agent where you want a hard deny on each call that would otherwise prompt. One exception applies: a mod you installed can still approve some of those calls.

```typescript
options: {
  permissionMode: "dontAsk"
}
```

That snippet is TypeScript. In Python, pass `permission_mode="dontAsk"` to `ClaudeAgentOptions`.